# Code review: a fast mode setting left on Claude Opus 4.8

A pull request for a support bot contains these request fields for the Claude API:

```json
{
  "model": "claude-opus-4-8",
  "speed": "fast"
}
```

**Comment 1 (blocking).** This pair of values is rejected. Anthropic removed fast mode, the option selected by `speed: "fast"`, for Claude Opus 4.8 on November 30, 2026, and the request now returns an error. The model has not been withdrawn, so the smallest fix drops one line:

```json
{
  "model": "claude-opus-4-8"
}
```

If the team still wants fast mode, make the opposite edit: switch the model to Claude Opus 5.5 and leave `speed: "fast"` in place.

**Comment 2 (blocking).** The same team runs agents in Claude Managed Agents that were configured with `speed: "fast"` on Claude Opus 4.8. Editing the request above does not change those agents, and each one needs its own update. To remain on Claude Opus 4.8, send a `model` object without `speed`, and restate in it every setting that should be kept. The update yields a new agent version. Putting that version to use takes the same changes that apply when a model is retired, so add those steps to the rollout plan.

**Comment 3.** Another service in this repository sends fast mode requests to a different model and can fall back to Claude Opus 4.8. Please open the fallback entry for that model and check its `speed` value. The check applies to both mechanisms, server-side fallback and the SDK middleware, because either one can route a fast mode request to a model that no longer supports it.